**Q: New here. Where do I type to reach Claude Tag, and do I really need the @ mention?**

You type in Slack itself. Claude Tag, available on Team and Enterprise plans, works in Slack: write to it in a channel, in a thread, or in a direct message, and it replies in that same place. In a channel, mentioning `@Claude` guarantees that it picks your message up, so use the mention whenever you want to be certain. A request might read: "@Claude can you investigate? Compare latency against this morning's deploy and find what's causing it." Claude then responds in the thread.